"Deploying Claude Enterprise with Confidence" on Claude Academy consists of 14 lessons and runs about 2.5 hours. It includes 1 quiz, and it offers a completion badge. The lessons cover the five decisions that shape a Claude Enterprise rollout, which are Structure & Identity, Access, Governance, Spend, and Visibility.